**Planning memo: benchmarking four Claude models at fast speed**

*Goal.* Measure output tokens per second for Claude Fable 5.2, Claude Mythos 5.2, Claude Opus 5.6 and Claude Opus 5.5 in fast mode (faster inference at premium pricing), using one platform so that the test harness stays uniform.

*Recommendation.* Run the Messages API benchmark on Claude Models on Google Cloud (Anthropic managed). No other platform has fast mode available for all four models.

*Options rejected.*

- **Claude Models on Google Cloud (Google managed)** comes close, offering the same group minus Claude Opus 5.5.
- **Claude API** does not list fast mode for Claude Opus 5.6.
- **Microsoft Foundry** would split the test in two, since its hosting options have no fast mode model in common. Claude Opus 5.5 is the sole entry under hosted on Azure, while Claude Fable 5.2 and Claude Mythos 5.2 are the only entries under hosted on Anthropic, all through the Messages API. The harness would also need a separate code path. Under either hosting option, a fast request goes to a deployment of a model whose ID ends in `-fast`, and it must omit the `speed` parameter that other platforms use.

*Follow-up phase with agents.* A second round through Managed Agents would cover fewer models. On the recommended platform, Managed Agents has fast mode available for Claude Opus 5.6 and Claude Opus 5.5. The Claude API is the only other platform listed for fast agents, with Claude Opus 5.5 available and Claude Opus 5 in research preview. The Google managed platform and Microsoft Foundry drop out of this phase, because their fast mode listings cover just the Messages API.